Priya builds an internal dashboard that shows her team what an automated Claude Code run is doing. It parses the stream-json output, Claude Code's machine-readable stream of a session. When Claude hands part of the work to a subagent, she wants the dashboard to show what that helper wrote and how it reasoned, and she had begun sketching a separate log collector to get at it.

Claude Code has a switch for this. Version 2.1.211, released July 15, 2026, added the `--forward-subagent-text` flag, which includes subagent text and thinking in stream-json output. The same release added the `CLAUDE_CODE_FORWARD_SUBAGENT_TEXT` environment variable for the same purpose, which suits setups where the environment is easier to change than the command line. Priya runs `claude --version` to confirm she has 2.1.211 or later, then adds `--forward-subagent-text` to the command that launches the run.